`model`, `system` and `tools` are top-level fields on `POST /v1/agents` in Claude Managed Agents under the `managed-agents-2026-04-01` beta. `model` selects the Claude model, `system` holds the system prompt, and `tools` lists the agent's tools. All three sit directly in the request body beside `name`, with no wrapper object around them.

```json
{
  "name": "Code Reviewer",
  "model": "claude-opus-5-6",
  "system": "You are a senior code reviewer. Be thorough and constructive.",
  "tools": [
    {
      "type": "agent_toolset_20260401",
      "default_config": { "permission_policy": { "type": "auto" } },
      "configs": [
        { "name": "web_fetch", "enabled": false },
        { "name": "web_search", "enabled": false }
      ]
    }
  ]
}
```